**Q: For every read tool in Claude's Trello connector there's a matching write tool, correct?**

Not quite. The Trello listing in the Claude marketplace shows eight read tools but only six write tools:

```
trelloWriteBoard
trelloWriteCard
trelloWriteChecklist
trelloWriteInbox
trelloWriteList
trelloWritePlanner
```

Boards, cards, checklists, the Inbox, lists and the Planner each have both a read tool and a write tool; for example, `trelloReadBoard` pairs with `trelloWriteBoard`. Members and workspaces are the two exceptions. The connector includes `trelloReadMember` and `trelloReadWorkspace`, but no write tool is listed for either one. That gap accounts for the difference between the eight read tools and the six write tools.